Finding the sign-in is the point to watch for Windows developers using Anthropic's `ant` CLI with the Claude API. The place where you signed in should also be the place where your code runs. That place can be the same one where the CLI was installed with this command:

```bash
curl -fsSL https://platform.claude.com/install/ant.sh | sh
```

On Windows, that curl install can be done in Windows Subsystem for Linux (WSL), so a sign-in made there calls for running the code in WSL too.